WebFetch is the Claude Code tool that Claude uses to look something up on a web page. For most pages, Claude doesn't see the full text. It asks a question about the page, and a separate model call reads the page and returns an answer. As a result, Claude's reply can omit anything on the page that its question didn't cover. In the terminal, pressing `Ctrl+O` shows the question Claude asked and the answer it received.